Different rates can apply to a late request of a turn than to its opening request, on certain Claude models. Picture a lengthy code generation task that pauses several times: every continuation shows the model what it has already written, and the prompt gets larger. On some models that accumulated output is enough to trigger long context pricing. Developers using the Resumable Messages beta should account for this growing prompt when they estimate what a turn will cost.